**Six months from now I'd like to be able to look back and see that a given user's credential once existed. How should I remove it today from its Claude Managed Agents vault?**

Archive it. Claude Managed Agents (beta) offers two ways to retire a vault, which is the collection of credentials for one end user, or a credential inside it. Deleting is a hard delete: the record is not retained, so there would be nothing to look back at. Archiving purges the secret but preserves an audit trail. For one credential, call `POST /v1/vaults/{id}/credentials/{cred_id}/archive`; for the whole vault, `POST /v1/vaults/{id}/archive`. Save delete for cases where you have no use for the history.